File reading and writing tools, bash command execution, the Zener compiler, the Zener language's documentation and a few examples made up everything Claude could draw on while turning a chip's documentation into a reference design. Nothing else was provided. Zener is a domain-specific language for describing printed circuit board schematics. This was the agentic setup of the reference design task that Anthropic and Diode Computers worked on together, described on December 12, 2025.